**If Claude Code can search my repo, why would I ever name the file?**

I've been coding for years and usually know where a bug lives, but I assumed naming the file was pointless since Claude finds it anyway.

**Answer:** You're right that Claude Code can search the codebase without help, but naming the file still pays off in two ways: it's faster, and it uses fewer tokens. So when you already know the relevant file, say so, using `@` plus the path, such as `@src/auth/login.ts`. When you don't know the location, just describe the outcome you want and why, and let Claude explore the code to find where the change belongs.